`.ttl(CacheControlEphemeralTtl::OneHour)`, called on `CacheControlEphemeral::new()`, gives a Claude API prompt cache entry a time to live (TTL) of one hour in the beta Rust SDK. The resulting value is an argument for `cache_control(...)` and fills the spot that `CacheControl::ephemeral()` would otherwise take, for example on a system prompt block:

```rust
let system = TextBlockParam::new(long_system_prompt)
    .cache_control(CacheControlEphemeral::new().ttl(CacheControlEphemeralTtl::OneHour));
let message = client.messages().create(params.system([system])).await?;
```